**The `session_thread` object**

`session_thread` is the `type` value of each thread in the example response of List Session Threads (`GET /v1/sessions/{session_id}/threads`, Claude API, Managed Agents beta). Its `id` begins with `sthr_` and its `session_id` with `sesn_`. The remaining fields are `agent`, `archived_at`, `created_at`, `parent_thread_id`, `stats`, `status`, `updated_at`, `usage` and `workflow_run_id`. Three can be null, as this excerpt shows:

```json
{
  "id": "sthr_011CZkZVWa6oJjw1rgXZpnBt",
  "archived_at": null,
  "parent_thread_id": null,
  "session_id": "sesn_011CZkZAtmR3yMPDzynEDxu7",
  "status": "idle",
  "type": "session_thread",
  "workflow_run_id": null
}
```